**Thinking and the context window**

Thinking, the Claude API feature in which Claude reasons through a problem before answering, counts against the context window, the space in tokens that a model works within. Reasoning tokens therefore use up room in that window. Thinking blocks from earlier turns can also remain in the context, depending on the Claude model. Thinking block clearing removes such blocks, at the price of Claude losing that reasoning and the prompt cache missing from the first cleared block.